On a train with no connection, a maintainer of a downstream Ruby app runs tests of the `anthropic` gem. Some pass, while others stop with `APIConnectionError`, and she wants to know whether her change broke them.

CLAUDE.md in anthropics/anthropic-sdk-ruby divides the tests. Only the generated `ResourceTest` suites under `test/anthropic/resources/**` need the mock API server, reached on port 4010 or at `TEST_API_BASE_URL`. An `APIConnectionError` in those suites means the mock isn't running; `./scripts/test` starts it.

The helper, credentials, middleware and client tests run offline against WebMock. So do two hand-written files that sit inside the resources directory and could be mistaken for generated suites: `resources/messages/streaming_test.rb` and `resources/beta/messages/streaming_test.rb`. She can run all of those without the mock server.